# How to send a Claude Messages API request billed to a customer

Some organizations can only send requests that are billed to a customer through Linked billing. These steps adapt a standard curl call for that case.

1. Post to `https://api.anthropic.com/v1/messages` with the headers `Content-Type: application/json`, `anthropic-version: 2026-10-21` and `Authorization: Bearer $ANTHROPIC_API_KEY`, and with `--max-time 600`.
2. Add the `anthropic-user-profile-id` header with the customer's user profile. Here it comes from a shell variable of your own.
3. Set `billing_policy.bill_to` to `"user_profile"`.

```bash
curl https://api.anthropic.com/v1/messages \
    -H 'Content-Type: application/json' \
    -H 'anthropic-version: 2026-10-21' \
    -H "Authorization: Bearer $ANTHROPIC_API_KEY" \
    -H "anthropic-user-profile-id: $CUSTOMER_PROFILE_ID" \
    --max-time 600 \
    -d '{
          "max_tokens": 1024,
          "messages": [{"content": "Hello, world", "role": "user"}],
          "model": "claude-opus-5-5",
          "stream": false,
          "system": [{"text": "Today'\''s date is 2024-06-01.", "type": "text"}],
          "thinking": {"type": "adaptive"},
          "billing_policy": {"bill_to": "user_profile"}
        }'
```

4. If the API returns HTTP 403, read `error.details.error_code`:
   - `linked_billing_required` means the request bills no user profile, or bills one that is linked to your own organization. Recheck steps 2 and 3 and make sure the profile is the customer's.
   - `user_profile_billing_not_authorized` has two possible causes that the response does not separate. The customer represented by the profile has not authorized you to bill them, or the authorization that your credential uses has ended.
   - `user_profile_not_billable` tells you only that this profile cannot be billed. The response offers no more specific code and no reason.
   - `permission_not_held` means the user or service account that the request acts for lacks a needed permission. Ask an organization admin for a role that includes it.